# How to Get a Reviewable Multi-Channel Package from Claude.ai

These steps produce a set of channel-specific files from one piece of writing, plus a single review page that colleagues can open.

**Step 1. Connect Google Drive.** Enable the Google Drive connector in Claude.ai. This is the required context for the workflow, because it lets Claude open the content you want adapted along with your earlier work. Useful items include the original document and a communication style guide. Claude can study these references so that the new copy follows your writing style.

**Step 2. Ask for two kinds of output.** Request an interactive artifact first, meaning one page built by Claude that shows all the versions together, and then a separate file for every format. If you want the artifact to have a particular look, attach screenshots and ask Claude to follow their design. After listing your target formats, add wording like this:

```
Create a beautiful interactive artifact first so I can review everything in one place. Match the design style that I included in the attached screenshots. Also, provide individual files for each format.
```

**Step 3. Leave time for it.** A request for several files may run longer than an ordinary one, since Claude builds each deliverable individually. Plan on a few minutes for the full package.

**Step 4. Publish the artifact.** Publishing gives the artifact a shareable URL that you can send to teammates and other stakeholders, which is handy for brainstorming and trading ideas. The people who receive the link can view the published artifact without having a Claude account.